**Streaming method on a noun my Claude Code mod provides: how? And who's calling my noun?**

Write the method as `async function*`. Claude Code 2.1.333 added streaming methods to nouns, the things a mod provides for mods to call, and that is the form a streaming method takes. If you declare a second parameter, it is handed `{ signal }`, on the condition that the parameter has no default value.

For the callers, open `/plugin`. The same release added a `Used by` row there, which lists the mods that call a noun a mod provides. That row shows which mods rely on your noun.